Farida's outdoor clothing brand has always presented itself as gear that lasts for years. A new ad draft leans hard on low prices and quick trends. The grammar is clean, yet she feels it pulls against what the company stands for.

This mismatch is the subject of the Messaging Pillars check in the `brand-review` skill, from the Marketing plugin in Anthropic's knowledge-work-plugins repository. Messaging pillars are the key themes a brand consistently communicates. With brand guidelines configured, the check asks whether content aligns with the defined pillars or value propositions, whether its claims are consistent with approved messaging, and whether the content is reinforcing or contradicting brand positioning. If Farida's configured guidelines name durability as a pillar, running `/brand-review` on the ad tests the draft against that theme.